**How can I tell whether a workspace's rate limit was set on the workspace itself or comes from the organization, using the Anthropic Terraform provider?**

Read `items.limits.source` in the `anthropic_workspace_rate_limits` data source. Every limiter value that the data source returns under `items.limits` has this read-only nested object, and it records where `value` came from. It has two attributes. `organization` marks a value taken from the organization because the workspace stores no override, and `workspace` marks a value that comes from a workspace-level override. Both are read-only, so you inspect them after Terraform reads the data source and cannot set them in configuration. The provider is in public beta, so breaking changes may require updates to your configuration.